**Widget says "Couldn't update." What now? It's one Claude made for my Android home screen.**

Tap the widget first. If the "Couldn't update" notice stays after that, open the widget's page in the Claude app and tap "Fix with Claude" or "Ask Claude," if one of those shows. You reach the page by tapping the widget outside its buttons, or by tapping the widget in Artifacts. These steps are for the home screen widgets that you ask Claude to make in a chat in Claude for Android, in beta on Pro, Max and Ultra plans. They're separate from the Claude widget that starts a new chat.